**Practice exercises: picking Claude build paths and guides, with answers**

**Exercise 1.** State in one sentence what a developer is trading when choosing among the Messages API, the Claude Agent SDK, and Claude Managed Agents.

*Answer.* The developer trades retained control against the amount of implementation work offloaded to Anthropic.

**Exercise 2.** A logistics team says, "We want as much control over our Claude agent as the platform allows." Name the path and the work the team accepts.

*Answer.* The Messages API gives the most control. In exchange, the team writes the agent loop, meaning the cycle that takes the agent through its task, and it runs its own tools and infrastructure.

**Exercise 3.** A two-person startup says the opposite: "We would like Anthropic to host the runtime, and the loop and tool execution too." Which path fits, and why does the Claude Agent SDK fall short?

*Answer.* Claude Managed Agents fits, because Anthropic hosts all three of those pieces there, which is the most a developer can offload. The Agent SDK would provide the loop and tool execution, but the startup would still be operating the process.

**Exercise 4.** A recipe-sharing app wants Claude to filter comments that break its rules. Where should its developer look for established techniques?

*Answer.* Anthropic's content moderation use-case guide is the match. It presents techniques and best practices for using Claude both for content filtering and for content moderation in general.